**Q: What events come out of `stream_turn` in Claude Commerce Agents? And I assume memory extraction happens whichever way I run the agent?**

That assumption is mistaken. In the anthropics/commerce-agents repository, memory extraction is available on the Messages API path only, so the Agent SDK and Managed Agents paths do not have it. You call it yourself after the turn's events have finished:

```python
async for event in agent.stream_turn(messages, session, state):
    ...
await agent.update_memory(messages, session)
```

As for the events, the Messages API runtime's `stream_turn` emits `text_delta`, `tool_call`, `ui`, `cart_update` and `turn_complete`. One name differs by role: the shopping agent emits `cart_update`, and on the merchant side, where the agent serves back-office staff, the corresponding event is `change_update`.